Earlier in the day, an engineer building an internal tool for a university library worked with Claude Code, Anthropic's agentic coding tool, on the code that checks who is signed in. Now she needs librarians and student assistants to have different rights, and she wants the new code built on the morning's work. She is deciding how to phrase the next request.

Anthropic's guide "How to scale agentic coding across your engineering organization" advises referencing previous work explicitly when building on earlier steps. Its example matches her situation:

```
Using the authentication middleware from earlier, now add role-based permissions.
```

The prompt has two parts. The first names the earlier piece, the authentication middleware, which is her sign-in checking code. The second states the new objective, role-based permissions, meaning rights that depend on a user's role.